A static-site builder for restaurants has an assistant that answers questions about each site's templates. The developer currently pastes a folder listing and several whole files into every prompt, guessing at what Claude will need.

With the Claude API's text editor tool (`str_replace_based_edit_tool`), Claude can ask for what it wants to see. The `view` command serves two purposes: it examines a file's contents, either all of it or a range of lines, and it lists what a directory holds. Its parameters are `command`, which must be `view`; `path`, the file or directory; and the optional `view_range` for line ranges in files.

A directory request arrives as a `tool_use` block, Claude's request to run a tool:

```json
{
  "type": "tool_use",
  "id": "toolu_02B19r91rw91mr917835mr9",
  "name": "str_replace_based_edit_tool",
  "input": {"command": "view", "path": "src/"}
}
```

A `path` such as `primes.py` requests a file instead. The application performs the read or the listing and returns the result.